An interview-practice tool needs follow-up questions that build on earlier answers. Its developer, Owen, has been making separate single-turn calls, so each question stands alone. His codebase is on TypeScript Agent SDK 0.2.x.

In the V2 session API, `unstable_v2_createSession()` creates a new session for multi-turn conversations:

```typescript
function unstable_v2_createSession(options: {
  model: string;
  // Additional options supported
}): SDKSession;
```

The single argument is an options object with a `model` string such as `"claude-opus-4-7"`, and further options are supported. The returned `SDKSession` keeps context across exchanges, so Owen calls `send()` for each turn and reads the reply from `stream()`.

This function is no longer supported, and Agent SDK 0.3.142 removes it. On current versions, he would use the `query()` API and pass an `AsyncIterable<SDKUserMessage>` for a multi-turn conversation.